**Q: How does the Brand Voice plugin pin down a brand's personality? Is there a standard format?**

There is one, called the "We Are / We Are Not" table. The brand-voice-enforcement skill in Brand Voice, a Tribe AI plugin for Claude Cowork, treats this table as the anchor of brand voice. It defines the brand's personality in paired attributes: each row puts something the brand is next to the boundary the brand should never cross. One illustrative row pairs "Approachable" (making complex topics feel manageable) with "Casual or sloppy", since approachable doesn't mean unprofessional. The skill calls these traits voice constants, because voice stays fixed across channels and audiences.